**Stream-stall hint in Claude Code 2.1.185**

The stream-stall hint is the message that Claude Code, Anthropic's agentic coding tool for the terminal, displays when the API response stream goes silent. Version 2.1.185 changed both its wording and its timing. The hint now reads "Waiting for API response · will retry in …", replacing the earlier text "No response from API · Retrying in …". It also triggers later than before, after 20 seconds of silence instead of 10.